Claude in Slack and the Slack connector are the two ways to use Claude with Slack that Anthropic introduced on October 1, 2025. Claude in Slack means adding Claude directly to a Slack workspace, so people can get its help in channels and threads. The Slack connector runs the other way: it links Slack to the Claude apps, so that Claude can search and reference relevant Slack messages during a conversation held in Claude.